Renaming the environment variable behind a stored API key is not an in-place edit in Claude Managed Agents (beta). The credential in the vault (the end user's credential collection) has to be archived and a replacement created, because `secret_name` is locked after creation. The same lock covers `mcp_server_url`, `token_endpoint` and `client_id`, which together with `secret_name` are the structural fields. An update does work for a new secret value, a new `display_name`, or, for environment variable credentials, a changed `injection_location`.